To hand Claude a request inside a small Slack conversation, a person starts a new group DM and includes Claude among its members while creating it. Once the conversation exists, the person writes a message that mentions @Claude and states what is wanted. Anthropic's changelog entry of October 2, 2026 gives this as the way to get started with Claude Tag in group DMs.